**Q: Grepping our repos for MCP beta strings. Which one should I flag as stale?**

Flag `mcp-client-2025-04-04`. That is the previous version of the MCP connector, the beta feature for reaching remote Model Context Protocol (MCP) servers from the Claude Messages API, and it is deprecated.

Two later strings may turn up as well. The connector's feature metadata gives `mcp-client-2026-11-21` as its beta header. Anthropic's basic Python example, which calls `client.beta.messages.create` with `claude-opus-5-6`, sends a different value:

```python
betas=["mcp-client-2025-11-20"],
```

Of the three strings, the April 2025 one is the version marked as deprecated.